# Design note: sending Claude Code traffic through a company proxy

**Goal.** Developers' Claude Code sessions should reach Claude through an LLM gateway or proxy that the team operates.

**Routing.** The mechanism for a custom API endpoint is the `ANTHROPIC_BASE_URL` environment variable. The `.credentials.json` file is not the place for it, because Claude Code manages that file itself through `/login` and `/logout`.

**Policy.** The managed setting `allowedProviders` (Claude Code v2.1.285 or later) lists the services a managed machine may use to reach Claude. A gateway or proxy is allowed by including `"customEndpoint"` in the list and by setting the gateway's URL in the managed `env` block. Both must be in the same managed source.

**Delivery.** Two options were considered.

1. Put the list in the managed source that already carries the rest of the policy on each managed machine. This is the chosen option.
2. Set the list only in server-managed settings, distributed from claude.ai. It would then reach only the sessions that fetch the organization's settings, which makes it a convenience for machines outside device management. It can't be counted as enforcement.

**Credential scope.** If the design supplies a credential through `ANTHROPIC_API_KEY`, `ANTHROPIC_AUTH_TOKEN`, or the `apiKeyHelper` script setting, that credential covers the CLI and the surfaces wrapping it, including the VS Code extension, the Agent SDK, and GitHub Actions. Claude Desktop and cloud sessions neither call the helper nor read those two variables, and they use OAuth. The exception is a desktop session running a third-party inference configuration, which authenticates with that configuration's credential.

**Interaction to watch.** Sessions that authenticate with any of those three credentials are blocked at startup when managed settings deploy `forceLoginMethod` or `forceLoginOrgUUID`.